The cold-start-interview skill in Anthropic's ip-legal plugin (claude-for-legal repository) spells out the choices at stake when it asks who handles escalations. A trademark clearance conflict has three named options: file, change the mark, or clear it with a consent agreement. A GPL-family copyleft dependency in a product the company distributes also has three: remove it, open-source the product, or re-architect. For an FTO (freedom-to-operate) blocker, a patent the product plausibly reads on, the skill instead asks who decides, offering engineering, product or the GC (general counsel).